Availability of `inference_geo` depends on how Claude is accessed. The parameter, which selects where model inference runs for a Messages API request on Claude 4.6 and later models, can be used on three platforms:

- the Claude API (first-party)
- Claude Platform on AWS
- Claude Models on Google Cloud (Anthropic managed)

The OpenAI SDK compatibility endpoint is an exception to watch for, since `inference_geo` is not available through it.